The total count of serious adverse events (SAEs), repeated occurrences of one type of SAE, severe adverse events or reactions, and increased frequency of events are examples of findings that might trigger a safety review. A protocol should name the findings that would temporarily suspend enrollment and/or study intervention use until such a review, routine or ad hoc, is convened. It should also state the reach of its halting rules: the whole study, particular arms, participant subgroups or other components. This comes from Section 9.4.6 of the FDA clinical protocol template in Anthropic's anthropics/healthcare clinical-trial-protocol skill.